**Entra ID kept rejecting our MCP server sign-in in Claude Desktop on 3P, so I turned on `omitResource`. Can I keep the short scope name?**

No. In a `managedMcpServers` entry, `oauth.omitResource` stops the app from sending the OAuth `resource` parameter, and with Entra ID the `oauth.scope` must then be written in full, in the form `api://<app-id>/<scope>`.

Check which app that ID belongs to. The `resource` parameter is what normally ties the token to the MCP server. Once it is omitted, the scope alone says which API the token is for, so it has to name this server's own app. A scope for a different app is accepted, and your server would then receive a token meant for that other app.